Pausing a flagged agent yourself is an option in risk detection for self-hosted Claude Managed Agents, alongside automatic pause. Automatic pause has the server act when a check finds three or more high-risk sessions in 24 hours, while a manual pause is your own decision about an agent that risk detection flagged. Keep in mind that a pause stops the agent's running sessions.